**`modelCatalogEnabled` and `modelCatalogUrl`**

`modelCatalogEnabled` and `modelCatalogUrl` are managed-configuration keys in the Connection category of Claude Desktop on 3P (third-party). The app labels `modelCatalogEnabled` as Model catalog metadata and `modelCatalogUrl` as Model catalog URL. Neither key has the Admin Console badge, the mark given to keys that also work with Admin Console deployments.